**Blocking an action in auto mode with no exceptions**

Some actions need to stay blocked in Claude Code's auto mode even when the user intends them or an allow exception would otherwise cover them. Version 2.1.136 (May 8, 2026) introduced a place for classifier rules of that strength: they apply regardless of user intent or allow exceptions. An unconditional rule of this kind belongs in `settings.autoMode.hard_deny`.